**`./workshop reset`**

`./workshop reset` clears all memory files in the Agent SDK Workshop (`anthropics/agent-sdk-workshop`), the hands-on materials for building agents with the Claude Agent SDK for Python. Its purpose is to give the participant a fresh start. The command removes every memory file, not a chosen subset.

```bash
./workshop reset
```

On Windows, it is prefixed with `python` and becomes `python workshop reset`.